The high-resolution tier, which covers Claude 4.7 and later models, can spend up to roughly three times more visual tokens (28×28-pixel patches) on an image than a standard-tier model does. Its added fidelity serves computer use, screenshot understanding and dense documents. Where that detail is unnecessary, downsample images before sending them to control token costs. Resizing ahead of upload also minimizes latency and makes coordinate-based workflows simpler.